A developer writing the runbook for a fleet-maintenance agent fills several rows with "handled by vendor": bad base image, runaway shell command, stolen key, old tool output. The agent's tools execute on the company's own hosts.

For Claude Managed Agents self-hosted sandboxes, all four rows are wrong. Anthropic orchestrates the agent loop, but it cannot:

1. fast-revoke a leaked environment key (`ANTHROPIC_ENVIRONMENT_KEY`, the worker's credential for one environment's work queue);
2. verify your container image or supply chain;
3. sandbox tool execution inside your container;
4. enforce retention once tool output reaches your infrastructure.

Each row needs an internal owner. The company keeps the key in a secrets manager and rotates it on exposure, checks its own images and dependencies, hardens the container with a least-privilege tool process, and handles its own log retention and redaction.